# Worked example: read-only GitHub Enterprise Server access in Claude Desktop on 3P

An engineering team wants Claude to read from its GitHub Enterprise Server instance without changing anything there. The instance is reached on a specific port. The administrator uses Claude Desktop on 3P (third-party) and writes this entry for the `managedMcpServers` managed-configuration key:

```json
{
  "name": "github-enterprise",
  "server": "github",
  "clientId": "<oauth-app-client-id>",
  "host": "https://github.example.com:8443",
  "scope": "<scope-one> <scope-two>",
  "toolsets": "<toolset-one>,<toolset-two>",
  "readOnly": true
}
```

The value `github` in `server` selects the connector bundled with the app. Someone editing in the in-app configuration window would find the same entry type under **GitHub**.

The `host` line carries the instance's base URL, where a github.com setup would leave it blank. Its port makes `clientId` mandatory, so the administrator supplies the client ID of a GitHub OAuth app with device flow enabled.

Having a client ID also makes `scope` usable. Its OAuth scopes are separated by spaces, and leaving the field unset would give Desktop's defaults. Had the team registered a GitHub App, the line would be ignored, since a GitHub App's registration sets its scopes.

The separator changes for `toolsets`, which lists github-mcp-server toolsets with commas. A blank value would enable the bundled server's default toolsets.

Finally, `readOnly` meets the team's main requirement. With it set to `true`, only read tools are offered, and the server does not register any write tool.